**The `haiku` alias in Claude Code, by provider**

`haiku` is the Claude Code alias for the fast and efficient Haiku model, and its version varies with the provider. The Anthropic API gives Haiku 5.5. Claude Platform on AWS, Claude Models on Google Cloud (Anthropic managed), Amazon Bedrock, Google Cloud's Agent Platform and Microsoft Foundry all give Haiku 4.5. On Claude apps gateway, the alias gives Haiku 4.5 if the gateway offers it; otherwise, on Claude Code v2.1.354 or later, it gives the newest Haiku the gateway offers.